**My agent called the same tool twice under `auto`. One call went through and the other didn't. Is that a bug?**

That is how the policy is designed. With the `auto` permission policy in Claude Managed Agents (beta), the server evaluates every tool call individually before it runs, so there is no fixed verdict per tool. The evaluation draws on context such as which tool is involved, the input for this particular call, the calls the agent made earlier, and your intent, meaning what you have asked for.

Because that context can change from one call to the next, two calls to one tool can get different outcomes. If you want no per-call evaluation, `always_allow` runs calls without a check and `always_ask` makes each call wait for your approval.